The last part of the program in Anthropic's async tool loop tutorial for the Claude Messages API starts the loop and cleans up after it. The cleanup runs however the loop stops, including after a failed request or an error during a wait. It has two jobs. First, final results of background tool calls that the loop never sent are added to `messages`, the conversation history. Second, the work of every call that is still running is stopped, and each of those calls is ended with a `failed` result in `messages`.